**Q: Very long prompts on Claude Sonnet 4 sound expensive. Did Anthropic suggest any ways to bring the bill down when it launched the 1M window?**

A: Anthropic pointed to two options in its August 12, 2025 announcement. The first was prompt caching: it said that combining caching with long context lets users reduce both latency and costs for Claude Sonnet 4. The second was batch processing, which Anthropic said can be used with the 1M context window for an additional 50% cost savings. These options were relevant because prompts over 200K tokens were priced higher on the Anthropic API at launch, at $6 per million input tokens and $22.50 per million output tokens.